**Q: With many agents porting files, how does the Claude Code Migration Kit stop each one from picking its own libraries and idioms?**

Section 1 of the kit's `templates/RULEBOOK.md`, "Ecosystem adoption," has the team decide once which of the target ecosystem's idioms are adopted and which are banned. The template's reasoning is that the target will offer idiomatic alternatives for everything, so without a ruling every agent decides differently and the codebase becomes "a museum of styles."

Decisions go in a table with a reason for each. It covers the async model, standard library I/O, string/bytes policy, third-party dependencies and the error model, whose row points to section 2. For third-party dependencies, the suggested default is none unless a rule in the table names the crate or package.